Claude Duet, a proactive agent, can do more with a big-picture goal than with a single task. A task is usually one step toward something larger, so a user who hands over tasks one at a time still has to kick off and coordinate the follow-up work. When the user shares the goal itself, Claude Duet knows what success looks like. It can then help plan the steps, spot problems early, or adjust as things change.